**Serving a self-hosted queue continuously on Linux**

To keep a Linux host picking up Claude Managed Agents sessions for a self-hosted sandbox (beta), run a process that goes on polling until it is stopped. First make `/workspace`, matching the path that holds skills and repositories in Anthropic's cloud sandboxes, and then point the process at it:

```bash
sudo mkdir -p /workspace && sudo chown "$USER" /workspace
ant beta:worker poll --workdir /workspace
```

Leaving out `--workdir` makes it work in whatever directory you launched from. The command doing the polling is the `ant` CLI's `beta:worker poll`.